**What does a linked customer see about my app on Anthropic's side?** *Trying to work out how much help content we have to write ourselves.*

Anthropic provides just two things in the customer's Claude Console for Linked billing (beta): the approval page and the Linked platforms page. Beyond those, support is yours. As the app operator, you field every other question about your app, and that includes questions about Claude usage that you billed to the customer's organization, even though Anthropic is the one billing them. Tell customers how to reach you, since those questions are meant to come to your team.